**Stateless mode in the official MCP SDKs**

Stateless mode is the way of running a Model Context Protocol (MCP) server in which the SDK does not generate a session ID. SEP-2567, "Sessionless MCP via Explicit State Handles" (created 2026-03-11, status Final), reported that every official MCP SDK except the PHP SDK already provided this mode when the proposal was written. Each SDK exposes it through its own setting, for example `sessionIdGenerator: undefined` in TypeScript and `stateless_http=True` in Python. The SEP is a historical record of the accepted design, so its statement describes SDK support at that time.